Twelve turbines report to a wind farm's monitoring agent, which checks them during a single conversation with the shift operator. The operator sent one message, yet the engineer who tracks spending finds that the model was called several times.

This session runs on Claude Managed Agents (beta) with async tools turned on, which means that the agent calls its tools from short scripts that it writes while it keeps working. Model requests in such a session don't come only from user messages. Whenever a script gives output, the agent can read that output in a new model request, so a script that reports several times can lead to several requests. A cost forecast built on the number of operator messages can come out too low. To limit the cost, the engineer sets a session budget in the request that creates the session, since one can't be added later.